**Q: My Claude Code task hooks log everything grouped by `team_name`. I figured that's the stable way to tell teams apart. Any reason not to keep building on it?**

There is one: `team_name` is deprecated and will be removed in a future release of Claude Code. The field appears in the JSON input of the `TaskCreated` hook (which runs as a task is being created) and the `TaskCompleted` hook (which runs as a task is being marked completed). It carries a team name derived from the session, such as `session-a1b2c3d4`.

It is also optional, so a given event may not include it even today. Make your logging script work when `team_name` is missing, and avoid adding new logic that depends on it.